**The MCP Apps Working Group and what it maintains**

The Model Context Protocol (MCP) has an official extension for interactive user interfaces, called MCP Apps. The MCP Apps Working Group defines this extension, evolves it, and maintains it. Its oversight covers the extension specification, the SDK, reference implementations, the security model, conformance work, and guidance. The purpose of this work is to let apps run safely and consistently across independent MCP hosts, the separate products in which apps run.

The extension is identified by the namespace `io.modelcontextprotocol/ui`. Its specification is kept in the `specification` folder of the `modelcontextprotocol/ext-apps` repository on GitHub. The group's specification work covers that text and the related SEPs, which are MCP's proposals for change.

For developers, the group maintains the SDK package `@modelcontextprotocol/ext-apps`. A reference host, example servers, and host integration examples accompany it.

Two areas of the specification describe how an app behaves at run time. The first is the *app lifecycle*: how an app is declared, initialized, persisted, and torn down. UI resource declaration and tool metadata are part of this area. The second is the *app interaction model*, which is the protocol that governs interaction among three parties: the user, the app, and the host. Bi-directional messaging and app tools are examples of what it covers.

A question about when an app starts or ends is therefore a lifecycle question, and a question about how an app and its host exchange messages concerns the interaction model. Both fall within the group's scope.